Lucía runs localization for a travel site and is prototyping in Anthropic's Agent SDK workshop (anthropics/agent-sdk-workshop, Python). Her main agent writes destination guides, and she has been pasting them into another window to get other languages. A sub-agent, a specialist that the main agent delegates to, can take that step over. She adds an entry to the workshop's `SUBAGENT_CATALOG` dict and fills in four `AgentDefinition` fields: `description` (when to delegate), `prompt` (the system prompt), `tools` and `model`.

```python
"translator": AgentDefinition(
    description=(
        "Translates text between languages. Use when you need to "
        "present content in a different language than the source."
    ),
    prompt=(
        "You are a professional translator. You will receive text "
        "and a target language. Produce an accurate, natural-sounding "
        "translation. Preserve tone and register. If a term doesn't "
        "translate cleanly, use the closest equivalent and note it "
        "in brackets."
    ),
    tools=[],  # translator works from the prompt, no tools needed
    model="haiku",
),
```